**Handling a reply that asks for multiple tools**

One response from the Claude API can request several tools at once, so code that handles only the first request is incomplete. Every request has to be run individually and answered with its own tool result block, the structure that reports a tool's output to Claude. The requests arrive as `ToolUseBlock` items, possibly alongside a `TextBlock`, in the list of blocks stored at `message.content`.